**Q: Two reasons I wanted thinking off: responses are slower than I'd like, and I don't want reasoning text in my UI. The Claude model we use has thinking always on. Any options?**

Each goal has its own answer, and neither involves disabling thinking, which always-on models reject with a 400 `invalid_request_error`.

For speed and cost, turn down the effort level. Setting `output_config.effort` to `low` minimizes thinking:

```json
{ "output_config": { "effort": "low" } }
```

For the interface, there is nothing to change. Claude models with thinking always on already omit the thinking text by default.

Remove `thinking: {"type": "disabled"}` from your Claude API request and omit the `thinking` field, so the model runs with adaptive thinking at the effort level you chose.